Only three official CMS/NUCC sites are open to WebSearch and WebFetch under the policy of Anthropic's prior-auth skill in the anthropics/healthcare repository. Ranked by role, they are the CMS Physician Fee Schedule (primary), CMS NCCI Edits (secondary) and the NUCC Provider Taxonomy at taxonomy.nucc.org (reference). Fetching from them is the fallback route, taken when no custom MCP connector for procedure codes is available. The job they serve is CPT/HCPCS code validation in the Intake & Assessment subskill.